# Questions and answers: why `-y` did nothing when Claude ran the install

**I asked Claude, in a Claude Code session, to run `claude plugin install` with `-y`. Why wasn't the command accepted?**

The `-y` (`--yes`) flag is ignored whenever the install runs inside a Claude Code session. That covers Claude's Bash tool and hooks alike.

**What was `-y` supposed to accept?**

A displayed install command. If a plugin's marketplace entry runs a command to install the plugin, or sets a `headersHelper` for the download, Claude Code shows that command and asks `Run this command now? [y/N]`. The majority of plugins never trigger this prompt.

**How do I finish the install?**

Open your own terminal and run it there:

```bash
claude plugin install formatter@my-marketplace -y
```

The `claude plugin` subcommands (also spelled `claude plugins`) are meant for a shell or script outside a session. Within a session, the plugin commands are `/plugin` and `/reload-plugins`.

**What happens if I see the prompt and say no?**

Nothing is installed and the exit code is `1`, but the wording depends on the kind of prompt:

| Case | Output | Exit code |
| :- | :- | :- |
| Command-source prompt declined | `Aborted.` | `1` |
| `headersHelper` prompt declined, or not confirmable without a TTY | `Aborted — the command was not run.` | `1` |

**Does "nothing installed" always mean failure?**

No. A plugin that is already installed at the requested scope yields a line such as `Plugin "formatter@my-marketplace" is already installed (scope: project)`, and the command exits `0`.